A language-tutoring startup creates its tutors from one shared template, which fixes where model requests run and swaps in a different Claude model per tutor. Most tutors save without trouble, but one request comes back with a 400 error.

The tutors are agents on Claude Managed Agents (beta), meaning versioned configurations of model, prompt and tools. The template sets `inference_geo` in the `model` object, like this:

```json
{"id": "claude-opus-5-6", "inference_geo": "us"}
```

Not every model supports that field. When `inference_geo` is set on an agent whose model doesn't support it, the API answers with a 400 error, so the model in the failing request is the thing to check.

The startup has two ways forward. It can choose a model that does support `inference_geo`, or it can drop the field for that tutor. An unpinned agent follows the workspace's default inference geo for each request.